Foundry is the platform to treat with caution when planning around Claude Fable 5.1's handling of edited conversations. On that model, changing an earlier turn invalidates thinking blocks, which is known as preserved thinking. Developers on Vertex, Bedrock, Claude Platform on AWS or the Claude API can use a beta feature connected to it, the opt-in controls beta. Its availability on Foundry remains unconfirmed.